**Tool definitions in the Claude Messages API**

A tool definition is the object that describes a tool to Claude. It has three keys: `"name"`, `"description"` and `"input_schema"`. The schema sets `"type": "object"`, lists the inputs under `"properties"` (each with its own `"type"` and `"description"`), and names the mandatory inputs in a `"required"` list. One or more definitions go into a list, which is passed as the `tools` parameter.

The schema can also hold the result of a task. The Claude Cookbook "Tool choice" notebook (published May 15, 2024) performs sentiment analysis this way: its `print_sentiment_scores` tool takes three required numbers, and Claude fills them in when it calls the tool.

```python
tools = [
    {
        "name": "print_sentiment_scores",
        "description": "Prints the sentiment scores of a given tweet or piece of text.",
        "input_schema": {
            "type": "object",
            "properties": {
                "positive_score": {
                    "type": "number",
                    "description": "The positive sentiment score, ranging from 0.0 to 1.0.",
                },
                "negative_score": {
                    "type": "number",
                    "description": "The negative sentiment score, ranging from 0.0 to 1.0.",
                },
                "neutral_score": {
                    "type": "number",
                    "description": "The neutral sentiment score, ranging from 0.0 to 1.0.",
                },
            },
            "required": ["positive_score", "negative_score", "neutral_score"],
        },
    },
]
```

The 0.0 to 1.0 range is conveyed in each property's description. In the Anthropic Python SDK, the following request offers the list and lets Claude decide whether to use it:

```python
from anthropic import Anthropic

client = Anthropic()
MODEL_NAME = "claude-haiku-5-5"
query = "Holy cow, I just made the most incredible meal!"

response = client.messages.create(
    model=MODEL_NAME,
    max_tokens=4096,
    tools=tools,
    tool_choice={"type": "auto"},
    messages=[{"role": "user", "content": query}],
)
```

Because `auto` leaves the decision to Claude, offering the tool does not guarantee a call to it. The three scores arrive only in a response where Claude uses the tool.